The `multiagent` field in an `ant apply` agent file lets a lead Claude API agent delegate to an agent defined in another file. Set `type: multiagent_20261001`, set `subagents` to `type: enabled`, and list the other file under `predefined_agents`. A path in that list requires `ant` CLI version 1.40.0 or later. This is `agents/lead.md`:

```markdown
---
name: Engineering lead
model: claude-opus-5-6
multiagent:
  type: multiagent_20261001
  subagents:
    type: enabled
    predefined_agents:
      - ./reviewer.md
---

You coordinate engineering work. Delegate code review to the reviewer.
```